Trying to switch thinking off is a dead end on Claude Mythos Preview, a model that always thinks, and the Claude API says so in an error whose second sentence describes the model's adaptive default and its extended thinking option. The fix is to drop `thinking` and reduce effort. The response carries status 400, type `invalid_request_error`, and the text `"thinking.type.disabled" is not supported for this model. Thinking defaults to adaptive mode when not specified; use "thinking.type.enabled" with "budget_tokens" for extended thinking.`